A small-office IT technician named Devraj has been asked to look over a colleague's Mac, where texts are passed to a Claude Code assistant. He opens the settings file and wants a map of what can appear in it before he touches anything.

The file is `~/.claude/channels/imessage/access.json`, used by the iMessage plugin for Claude Code in the anthropics/claude-plugins-official repository. It has six top-level keys:

- `dmPolicy`: handling for texts from senders not on the allowlist.
- `allowFrom`: handle addresses (phone numbers or emails) allowed to reach the assistant.
- `groups`: group chats the assistant participates in.
- `mentionPatterns`: regexes that count as a mention.
- `textChunkLimit`: the threshold for splitting outgoing text.
- `chunkMode`: the splitting strategy.

The first four decide which messages get in, and the last two shape delivery. The `/imessage:access` commands edit this file, and running `/imessage:access` alone prints the current state.